Organization settings > Artifacts is where Claude Slides, Claude's feature for building and editing slide decks, gets turned on for Team and Enterprise plans. An owner of the organization makes that change. If you are on one of these plans and Slides isn't offered anywhere in Claude, ask an owner to turn it on there.